Instructions attached to a project do not take effect automatically after the project is copied from Claude for Government Web into Claude Desktop. Claude holds off on following them, and the project shows a notice, until the user accepts them. A user who wants to change the wording first selects Review instructions, then edits and saves; one who is happy with the existing wording selects Use as is.